**404 on a file ID that worked yesterday**

*We cached attachment IDs from the Compliance API (Claude Enterprise), and one now returns 404. The project uses the new projects experience. Should I record the file as deleted?*

Not on that evidence. In the new projects experience, where a project has `is_coordinated` set to `true`, a file receives a fresh ID every time it is saved, and the earlier ID starts returning 404. The file may well still exist under its newer ID. Call List project attachments again to pick up the current one:

```bash
curl --fail-with-body -sS -G \
  "https://api.anthropic.com/v1/compliance/apps/projects/$PROJECT_ID/attachments" \
  -H "x-api-key: $ANTHROPIC_COMPLIANCE_ACCESS_KEY" \
  -H "anthropic-version: 2026-10-21"
```

`$PROJECT_ID` stands for the project's ID.